Claude Fable 5.2 and Claude Fable 5.1 were both trained on data up until June 2026. That month is their knowledge cutoff, the date up to which a model's training data extends. The higher version number of Fable 5.2 does not come with a later cutoff than Fable 5.1 has. Both models may be unaware of events or information from after June 2026, and may not have accurate information when asked about them.